**Create a Dream with curl (`POST /v1/dreams`, Claude API)**

`POST https://api.anthropic.com/v1/dreams` creates a dream, an asynchronous job that reorganizes a memory store using past sessions. The JSON body carries `inputs` and `model`. The request below sends four headers: `Content-Type: application/json`, `anthropic-version: 2026-10-21`, `anthropic-beta: dreaming-2026-04-21`, which this beta endpoint requires, and `Authorization: Bearer $ANTHROPIC_API_KEY`. `inputs` needs exactly one `memory_store` entry and one `sessions` entry. The IDs and the model value shown are placeholders.

```bash
curl https://api.anthropic.com/v1/dreams \
    -H 'Content-Type: application/json' \
    -H 'anthropic-version: 2026-10-21' \
    -H 'anthropic-beta: dreaming-2026-04-21' \
    -H "Authorization: Bearer $ANTHROPIC_API_KEY" \
    -d '{
          "inputs": [
            {"type": "memory_store", "memory_store_id": "memstore_..."},
            {"type": "sessions", "session_ids": ["sesn_..."]}
          ],
          "model": "string"
        }'
```